A call with a software vendor is scheduled for Thursday, and the head of engineering at a games company has never bargained over a contract of this size. He wants background on the seller, its product range and an approach to the conversation.

Among the 14 tools on Tropic's listing in the Claude marketplace, five are named for suppliers, negotiation and insights. Two carry the word "supplier": `get_supplier_intelligence` and `list_supplier_products`. One refers to bargaining: `get_negotiation_playbook`. The remaining two are named for insights, one from experts and one about the market: `list_expert_insights` and `list_market_insights`. Tropic's tagline is "Save money on Software + AI contracts", and it argues that software and AI pricing isn't public, so an internet search won't reveal overpayment. The engineer would connect Tropic through the listing's "Add to Claude" option.